**Q: I thought what a refusal costs depends on its category. Does that hold when the refusal hits a request that's continuing a turn?**

It does not hold once replay has started. In Resumable Messages (beta, header `resumption-2026-10-08`), a resuming request continues a turn, and the API replays the incomplete block, the content left unfinished by the previous request. If the refusal comes after the API has begun that replay, you pay for the request's input and for any new output.

The rates that apply are the ones for a refusal partway through the response, and they apply whatever the refusal category is. If another model then starts the refused text again, you pay for both models' output.